Every month, a cleanup job at a crossword-generator startup deletes cloud encryption keys tagged "experiment." A developer there has just made such a key and plans to point one Claude Platform workspace at it, assuming she can switch back if the trial disappoints.

She can't. On Claude Platform, attaching a customer-managed encryption key (CMEK), meaning a key the customer created in AWS KMS, Google Cloud KMS or Azure Key Vault, can't be undone. If that key is deleted afterward, Anthropic can't recover the data it protects. She should take the key out of the cleanup job's reach and settle on the workspace before running the Admin API attach call, shown here in the Python SDK:

```python
client = anthropic.Anthropic()

workspace = client.organization.workspaces.update(
    "<workspace-id>", external_key_id="ekey_<id>"
)
```

The create and validate calls come first. The warning about permanence belongs to this third call.